A warehouse supervisor already uses Claude for drafting shift notes, and she wonders whether she can look up her own HR details there too, without asking someone in the HR office each time. Her employer keeps its HR records in isolved.

The isolved People Cloud connector, listed in the Claude marketplace, is built for this case. Its listing carries the tagline "Your isolved data, inside Claude" and says that the connector gives employees self-service access to their own HR data inside Claude. Self-service means that she retrieves the information herself, and the data in question is her own.

She starts from the marketplace listing, which has an "Add to Claude" button. The connector authenticates via OAuth. What she can then do depends on her employer's setup, because capabilities vary based on the organization's isolved configuration and enabled services.